**Road trip planner (anthropics/claude-quickstarts)**

The road trip planner, found at `managed-agents/roadtrip-planner` in the anthropics/claude-quickstarts repository, is a Next.js chat built directly on a Claude Managed Agent session. It uses no chat framework and no database, because the session's event log serves as the app state. The quickstart teaches four API features: session event streaming with `event_deltas`, the `injection_location` field on vault credentials, per-session overrides with `agent_with_overrides`, and `multiagent` coordinator rosters.